**Check versions before building the sandbox image**

A sandbox image for self-hosted Claude Managed Agents (beta) should contain a worker that authenticates with nothing but the session's secret, so the environment key, which opens every session, can stay outside. Older workers cannot do this. For an SDK worker, install Python SDK 1.5.0, TypeScript SDK 0.125.0, or Go SDK 1.72.0, or anything later. For the `ant` CLI worker, 1.32.0 or later is enough, unless sessions use memory stores, in which case it takes 1.33.0 or later.